Claude Sonnet 5 is an earlier Sonnet model with near-Opus quality on coding and agentic work. On the Claude API it runs adaptive thinking whenever the `thinking` parameter is omitted, and manual `budget_tokens` has been removed. Non-default sampling parameters are rejected, and on API version `2026-10-21` any value is rejected. The `effort` setting on Claude Sonnet 5 accepts `low`, `medium`, `high`, `xhigh` and `max`.